**Q: Got a 400 when sending a tool result for a workflow run's call. The run had already finished. Why?**

The call was most likely closed and its thread archived. In Claude Managed Agents with async tools (beta, header `managed-agents-2026-04-01`), when the server accepts the result of a workflow run's thread, it also ends that thread's scripts and closes their calls. A call that your client was still working on no longer needs an answer at that point.

Once the server has archived the thread, a result that you send for such a call can return 400. A client that handles calls for workflow runs should be ready for that response when its result arrives after the thread's result was accepted.